**Q: Could we split the load by team? Same Claude Enterprise MCP tunnel, but install A routes to `docs` and install B routes to `search`.**

That layout isn't how additional installs work. Another install of an existing tunnel has to use the same routes as the existing install. If the first has `docs` and `search`, the second defines both too, under `routes` in `config/mcp-proxy.yaml` and by name under `servers` in `config/tunnel-client.yaml`:

```yaml
routes:
  docs: http://docs-mcp.example.corp:8080
  search: http://10.0.12.7:9000
```

```yaml
servers:
  - name: docs
  - name: search
```

The new install also uses the same tunnel ID and tunnel domain in its `.env` file. If all you want is one more host beside a running Docker Compose install, follow the add-a-host procedure instead, which copies the first host's files.